Facilities coordinator Marcus is moving a team from the third floor to the fifth, and he wants his automation to record where each meeting room now belongs. The automation was already planned around the permission for editing a room's profile, and he wonders whether the move falls under that same entry.

It has a separate entry. In `granular-scopes.md`, the granular OAuth scope reference of the partner-built Zoom plugin in Anthropic's knowledge-work-plugins repository, the endpoint Change a Zoom Room's location has its own scope, meaning its own permission string:

```
zoom_rooms:update:room_location:admin
zoom_rooms:update:room_location:master
```

The endpoint Update a Zoom Room profile is listed with a different scope, `zoom_rooms:update:room`, also in `:admin` and `:master` forms. Both are update actions, but the resources differ: `room_location` for the move and `room` for the profile. Marcus adds the `room_location` scope to his plan.